# Questions from teams leaving Claude Sonnet 5.5 for Claude Opus 5.6

**Our Messages API requests set `thinking: {"type": "between_tools"}`. Can that stay?**

No. On Claude Sonnet 5.5 that type switches off up-front thinking, but Claude Opus 5.6 (`claude-opus-5-6`) answers it with a 400 error. Either set the type to `"adaptive"` or leave `thinking` out of the request.

**We chose `between_tools` to keep thinking small. What does that job now?**

The effort level, set in `output_config`, governs how much Claude Opus 5.6 thinks, so pick a lower one. Raise `max_tokens` too, so that thinking has room. A Sonnet 5.5 body with `"max_tokens": 4096` and `between_tools` turns into this JSON:

```json
{
  "model": "claude-opus-5-6",
  "max_tokens": 16000,
  "output_config": { "effort": "low" },
  "messages": [{ "role": "user", "content": "..." }]
}
```

**Will our status messages keep appearing?**

They might vanish without any error. A progress update is text between tool calls that runs longer than a sentence or two. With `between_tools`, Claude Sonnet 5.5 supplies a summary in each one. Claude Opus 5.6 hides them by default, because its `thinking` blocks arrive empty until the `display` field of `thinking` is set.

**How do we get progress summaries without the reasoning?**

Use the beta value `"updates"`, which returns a summary of every progress update while the reasoning stays hidden:

```json
"thinking": { "type": "adaptive", "display": "updates" }
```

The request must also carry the `thinking-display-updates-2026-08-18` beta header.